**Q: I've just started in property management and I'm still learning what goes into these summaries. If I give CREparser Lease Abstraction a lease, what do I actually get back?**

You attach the lease and receive a lease abstract, meaning a summary of the lease's terms. CREparser Lease Abstraction, a connector in the Claude marketplace, names these topics in its listing: parties, premises, rent and escalations, expenses, deposit, renewal, termination, assignment and holdover. The list ends with "and more", so those topics are not the full extent of what an abstract can cover. The listing also says that every term in the abstract is linked to its highlighted clause, which lets you compare the summary of, say, the termination terms with the lease's own language.